Claude's voice mode does not detect the user's language automatically, Anthropic noted in its July 23, 2026 announcement. Switching away from English takes one of two steps: asking Claude out loud, or selecting the language from the language picker in voice settings. The language has to be set for voice mode specifically, because a user's previous language settings do not carry over.